**Q: I've read what Panther built with Claude, but where did the company say it was heading next?**

In Anthropic's case study on Panther, a security monitoring platform for the cloud, founder Jack Naglieri set out a multi-agent vision: "We believe a multi-agent security monitoring platform can reduce the overall mental load of running a security operations program while improving alert quality, triage time, and proactive identification of suspicious patterns across your Enterprise." He stated this as Panther's belief. At the time of the case study, Panther planned to incorporate Claude into more vertical use cases in the security team, with rule writing named as one of them.